A team that has launched Claude Tag (Claude in Slack, on Team and Enterprise plans) may want Claude in a private channel, or in a channel that wasn't selected at launch. Both needs are handled inside Slack itself: open the channel Claude should join and run the invite command there, `/invite @Claude`.